**The Claude Platform on AWS base URL for analytics calls**

The Claude Platform on AWS base URL, together with that platform's own authentication, is how AWS customers reach the usage and cost endpoints of the beta Usage and Cost Analytics API. An Admin API key isn't used. Authorization comes from AWS IAM, through the `ListAccountUsage` and `ListAccountCost` actions. An endpoint belongs to one AWS region, and a request to it covers only the workspaces in that region. Reporting on the entire organization takes a call to each region's endpoint.